# Which endpoint fits the task? A guide for organization administrators

These questions map common administrative tasks to endpoints of the beta Claude API.

**Would this plugin marketplace synchronize into claude.ai?** The answer depends on its form. For a public GitHub repository, call `POST /v1/organizations/plugin_marketplaces/validate_repository`. For a `.zip` of the marketplace directory, call `POST /v1/organizations/plugin_marketplaces/validate_archive`. Either check runs without connecting or storing the marketplace.

**How do future Plugins get an installation setting automatically?** An installation setting says which members a Plugin is for. `POST /v1/organizations/plugin_marketplaces/{marketplace_id}` sets a default for one of the organization's own marketplaces. That default becomes the organization-wide setting of every Plugin there without a setting of its own, including those added later. `GET` on that path retrieves the marketplace by ID.

**Which Connectors does the organization have, and what do roles grant?** `GET /v1/organizations/connectors` lists them, most recently added first, and `GET /v1/organizations/connectors/{connector_id}` fetches one. For the grants of each RBAC Role on that Connector, use `GET /v1/organizations/connectors/{connector_id}/rbac_roles`.

**Can a directory connector be blocked before anyone requests it?** Yes. `POST /v1/organizations/connector_request_blocks/{directory_connector_id}` blocks it for the organization whether or not a member asked. `DELETE` on that path lifts the Connector Request Block, after which members can ask again.

**How far along are members in Claude Academy?** `GET /v1/organizations/academy/enrollments` lists Academy Enrollments, each of which shows a member's progress in a single course.